**Incident review: the access job that failed on its second run**

*System:* a Python job that places support staff in a group of a Claude Enterprise (claude.ai) organization through the Admin API.

*What happened.* The job stopped halfway on Monday and was restarted from the top. The restart failed with a 400 on the first name. Later, one name failed with a 404.

*Cause of the 400.* The job assumed that repeating `POST /v1/organizations/rbac_groups/{rbac_group_id}/members` was harmless. That call is not idempotent. The first request for a person returns an `rbac_group_member` object with `rbac_group_id`, `user_id`, `email` and `created_at`, and a request for someone already in the group is rejected with 400.

*Cause of the 404.* That person had not yet joined any of the enterprise's organizations, and the endpoint accepts only the `user_id` of an existing member. People who have not joined get their groups through `rbac_group_ids` when their invite is created.

*Fix.* The job now reads the membership with the Anthropic Python SDK and skips anyone already present:

```python
client = anthropic.Anthropic()
group_id = "rbac_group_01UvWxYzAbCdEfGhIjKlMn"
wanted = ["user_01AbCdEfGhIjKlMnOpQrSt"]

members = client.beta.organization.rbac_groups.members.list(group_id, limit=100)
present = {member.user_id for member in members}

for user_id in wanted:
    if user_id not in present:
        client.beta.organization.rbac_groups.members.add(group_id, user_id=user_id)
```

The Enterprise Admin API key needs `read:rbac_groups` for the listing and `write:rbac_groups` for the adds.

*Follow-up.* The skip works only if the whole membership has been read. The list response carries `data`, `has_more` and `next_page`, ordered oldest first, and it includes only current members of the enterprise's organizations. A page can therefore hold fewer than `limit` entries while `has_more` is `true`, so a short page must never be treated as the last one.